**What the Anthropic Go SDK takes from response headers**

Three pieces of information in the headers of a Claude API response affect how the Anthropic Go SDK handles a failure. They answer whether to try again, how long to wait, and which request failed.

*Whether to retry.* For most methods, such as `client.Messages.New()`, the SDK normally judges a response by its status: 408, 409, 429 and 5xx are retried. An `x-should-retry` header takes precedence. A value of `false` stops a retry on a status that would otherwise qualify, and `true` prompts one where the status alone would not. Some create methods, such as `client.Beta.Agents.New()`, follow narrower rules: they retry only on a 429 or when the SDK couldn't connect, and `x-should-retry: true` doesn't extend that list.

*How long to wait.* The `retry-after` header sets the pause before the next attempt. Without that instruction, the SDK applies a short exponential backoff.

*Which request failed.* When a call ends in an error status, the returned `*anthropic.Error` has a `RequestID` field filled from the response headers. Anthropic support can use this ID during troubleshooting. It also appears, when there is one, in the text of `err.Error()` next to the status code.

The number of retries is the application's choice. The default maximum is 2, and a client built as follows performs no automatic retries by default on any request:

```go
client := anthropic.NewClient(
	option.WithMaxRetries(0),
)
```